**`resourceLinks` in the Claude Agent SDK**

`resourceLinks` is the array where a TypeScript application finds the resource links that a custom tool returned as `resource_link` blocks. It sits in the `tool_use_result` field of the user message. The Python Claude Agent SDK works differently for an `@tool` handler, where the application reads the links from the tool result's text blocks. A standalone server is a separate case in Python and involves a `resourceLinks` key.